A graduate student has defined a planning agent and a web-reading helper for a survey of museum admission prices, but nothing has run yet. He needs to know how to put his question to the team.

In Managed Agents (beta `managed-agents-2026-04-01`), the Claude Cookbook orchestrator-pattern notebook takes three steps with the Python SDK. It creates an environment of type `anthropic_cloud` with unrestricted networking. Next it opens a session for the orchestrator, the agent that plans and delegates, with a budget that caps the whole team's list cost. Finally it sends the question as a `user.message` event. The budget amount is in cents, so `"1000"` is $10. Below, `orchestrator` is the agent he already created with `client.beta.agents.create`, and `QUESTION` is his question as a string.

```python
import anthropic

client = anthropic.Anthropic()
BETAS = ["managed-agents-2026-04-01"]

env = client.beta.environments.create(
    name="research-fanout",
    config={"type": "anthropic_cloud", "networking": {"type": "unrestricted"}},
)
session = client.beta.sessions.create(
    agent=orchestrator.id,
    environment_id=env.id,
    budget={"type": "limit", "max_list_cost": {"currency": "USD", "amount": "1000"}},
    betas=BETAS,
)
client.beta.sessions.events.send(
    session.id,
    betas=BETAS,
    events=[{"type": "user.message", "content": [{"type": "text", "text": QUESTION}]}],
)
```